Scheduled deployments are the Claude Managed Agents feature for running an agent on a timetable. The timetable is a cron schedule. With a scheduled deployment in place, the agent starts sessions by itself at the scheduled times, so a person or an application does not have to start each of those sessions.